**Q: Coding agent on Claude Opus 5.6. A teammate posts a note while tools are running, I forward it as a system-role message behind the tool results, and sometimes it has no effect. Wording problem?**

It may well be. Claude Opus 5.6 might ignore a mid-conversation `role: "system"` message that follows tool results unless the message names its source. Begin your application's text with a line saying where it came from, then give the content:

```json
{"role": "system", "content": "This app received the following while you were working. Skip the billing module."}
```

The Claude API's usual placement rules still hold. The message goes in `messages[]` after a `user` message (or an `assistant` message ending in server-tool use), and it is either the last entry or followed by an `assistant` turn.